**I'm new to self-hosting Claude Managed Agents. My MCP tool returned a long result, comfortably under 8 MiB, and there was no error. But the agent answered as if it never saw some of the data. What happened?**

The likely cause is shortening. In self-hosted Claude Managed Agents, long results from Model Context Protocol (MCP) tools are shortened, so the model might read only part of a result. Your server stores up to 8 MiB of it, but storing a result does not mean the model reads all of it. Staying under 8 MiB avoids the refusal, in which the model reads an error in place of the result. It does not guarantee that the whole result reaches the model.